SAM.gov is described as the central federal contract opportunity system in `opportunity_sources.md`, a reference file of the grant-rfp-writer skill in Anthropic's Small Business plugin. The file notes that it can be searched by NAICS, set-aside type, agency, place of performance and posting date. Among those filters, it rates the set-aside ones as the highest-value for a small business.